To refer to a person or a channel in a Slack message, the text carries an ID enclosed in angle brackets. A person is mentioned as `<@U123456>` and a channel as `<#C123456>`, where `U123456` and `C123456` are sample values standing in for a real user ID and channel ID. These are the mention forms of Slack's mrkdwn markup, documented in `slack-messaging`, a skill in the partner-built Slack plugin at anthropics/knowledge-work-plugins.